**Glossary: Claude Managed Agents terms for Go developers**

The Go SDK exposes Managed Agents under `client.Beta`.

**Agent.** The object that holds `Model`, `System` and `Tools`. It is created with `client.Beta.Agents.New()`, and it must exist before any session can start.

**`agent_with_overrides`.** A form of the session's `agent` parameter that gives one session a different model, system prompt or tools from those on the agent object. The override applies to that session only.

**Control plane.** Creating and updating agents and environments. The Anthropic CLI handles this side.

**Data plane.** Starting sessions with a stored agent ID. Application code handles this side.

**Environment ID.** The identifier of an environment made with `client.Beta.Environments.New`, read from `environment.ID` and beginning with `env_`. The call that produces it takes a context first, for example `context.Background()`, and returns an error alongside the environment. Check that error before reading the ID.

**`OfBetaManagedAgentsAgent`.** The typed variant of `anthropic.BetaSessionNewParamsAgentUnion`, used when the session needs a specific agent version. Go SDK 2.16.0 and earlier name this field `OfBetaManagedAgentsAgents`.

**`OfString`.** The variant of the same union that carries only the agent ID. It is sufficient whenever no particular version is required:

```go
Agent: anthropic.BetaSessionNewParamsAgentUnion{OfString: anthropic.String(agent.ID)},
```

**Session.** What `client.Beta.Sessions.New` starts. It points at an existing agent through its `Agent` parameter and cannot take the place of creating that agent.